**I'm building log alerts for our Claude Platform MCP tunnel. Which proxy message shows that an upstream server was blocked because of its address?**

Match on this line, where `<ip>` is the address in question:

```
IP validation failed: <ip> is not a private address
```

The tunnel's proxy writes it when the hostname of an upstream MCP server resolves outside the ranges it dials by default: `10.0.0.0/8`, `172.16.0.0/12` and `192.168.0.0/16`, the RFC1918 set. That check is the proxy's SSRF protection. When the alert fires, decide whether the address is legitimate. If it is, add the narrowest covering CIDR to `upstream.allowed_ips`, and list the private ranges your other upstreams use, because that setting replaces the default. MCP tunnels on Claude Platform are in research preview.